The `verifier` sub-agent is an optional component that participants can add in the customer-support breakout of Anthropic's agent-sdk-workshop repository. A sub-agent is a helper agent that handles one piece of work for the main agent. The job of `verifier` comes before a reply is sent: it checks that the facts in the reply match the customer's actual plan and history. Adding it is one of the breakout's suggested experiments in component selection.